Three volunteers maintain a food bank's inventory tools, on a Mac, a Linux box and a Windows desktop. They want Claude to use those tools without exposing them publicly, and they are checking which computer is ready for a trial.

The feature is MCP tunnels on Claude Platform, in research preview with access by request. Its quickstart needs three things:

- Docker and Docker Compose, on a machine with outbound internet access.
- A role in the Claude Console that can manage MCP tunnels.
- OpenSSL 1.1.1 or later, used to generate the certificates.

OpenSSL is where the machines differ. It comes preinstalled on macOS and on most Linux distributions, so those two volunteers probably only need to confirm the version. The Windows volunteer has to install OpenSSL separately and make sure the `openssl` binary is on the `PATH`.